HELD is the label that Claude for Manufacturing's `supplier-quote-request` skill puts on a supplier email draft when any of four conditions is true: no contact address on file, no response due date in the released package, the drawing revision not verified, or the supplier not confirmed approved for the process with no requalification decision from the buyer. A held draft passes through the same outbound check and is emitted under `=== SUPPLIER EMAIL — HELD — <supplier> ===`. Chase and restatement drafts are treated likewise, with `SUPPLIER CHASE — HELD`.